Last year's meeting-minutes output was saved as the answer key when a project-management company began testing a successor model on the Claude API. The current model wins the comparison easily, and the team nearly cancels the upgrade.

The result was built into the eval. In a migration, gold answers (the references used for scoring) that are derived from the incumbent model make the incumbent look best by construction. The successor is penalised for every stylistic difference, such as listing action items before decisions, even when its minutes are accurate. The eval audit rule is firm: never use model A's outputs as gold when the question is A vs B. The team drops similarity to the saved minutes as its measure. It scores both models with a rubric of stated criteria or a pairwise judge, which compares two outputs directly.